# Design note: what Claude Code downloads when a user adds a plugin marketplace

A repository layout for Claude Code plugins has to account for which files reach the user's machine. That depends on how the marketplace, the catalog that lists the plugins, is added.

**A JSON URL brings one file.** When the address is something like `https://example.com/marketplace.json`, Claude Code retrieves `marketplace.json` alone. It makes no requests for plugin files by relative path on that server. An entry with `"source": "./plugins/my-plugin"` therefore refers to a directory that was never downloaded.

**A git URL brings the repository.** Relative sources work when the marketplace lives in a git repository and users add it by the repository URL, because Claude Code clones the whole repository for a git source.

**Submodules are selected.** The clone includes only the git submodules that hold plugin files. Releases before v2.1.295 fetched every submodule. For a plugin located at the marketplace root, Claude Code decides by reading two things: the paths in the plugin's configuration and the text of the plugin's files. It cannot see a path that a script builds at runtime, so a submodule reached only that way is an empty directory after install.

**Consequence for root plugins that vendor tools.** Reference the submodule with a full, literal path in a place that Claude Code reads, for example in a hook command:

```text
${CLAUDE_PLUGIN_ROOT}/vendor/tool/run.sh
```

The effect is wider than the one path: Claude Code then fetches every submodule in the repository for that plugin.